The `repository_id` claim identifies your repository in a Claude API federation rule for GitHub Actions. It matters because that issuer, like the issuer of any hosted CI service, serves many customers. Each rule on such an issuer must name your own organization, project, or repository on that platform; a rule that names none would accept every customer's tokens. The API rejects rules of that kind on certain shared issuers, including GitHub Actions and GitLab.com, but the check shouldn't be relied on for other issuers.